# Settings levels and inheritance in Claude Tag Slack channels

A Claude Tag Slack channel can store settings of its own, and settings levels above the channel can also supply values. The `anthropic_beta_claude_tag_slack_channels` data source in the Anthropic Terraform provider exposes six read-only attributes under `items.settings`: `enabled` (whether Claude is on), `environment_id`, `guest_policy`, `instructions`, `model` and `reply_mode`. Three different rules govern how the levels combine.

**Nearest level decides.** Four settings work this way: `enabled`, `environment_id`, `guest_policy` and `model`. Whichever level closest to the channel sets the value determines it.

**Levels add up.** The `instructions` setting is cumulative. No single level wins; the text from every level that sets instructions is joined together, with the broadest level's text first.

**Nothing is passed on.** The `reply_mode` setting, which describes how Claude takes part in the channel, is stored only by a channel. No settings level hands one down, so on a workspace it is always null. Its options are `always_awake`, `automatic`, `mention_only` and `thread`. A null on a channel means none has been stored yet, in which case Claude follows the reply mode chosen in Slack if there was one, and `automatic` otherwise. Once stored, a reply mode can be changed but never cleared.

Whether the data source shows the combined outcome depends on the boolean argument `include_inherited`. Set to `true`, it makes `settings` report what applies in each channel after the higher levels are taken into account, and each member of `sources` names the level behind a value. Set to `false` or omitted, it leaves `settings` showing just what the channel itself stores.